**Briefing: device tools in the Roboflow plugin**

**Subject.** Roboflow has a plugin in the Claude marketplace that links an AI agent such as Claude to Roboflow. The listing is found at claude.com/marketplace/plugins/roboflow and carries the tagline "Build, search, and run computer vision with Roboflow."

**Device tools.** Twelve of the tool identifiers on the listing start with `devices_`. Sorted by the words in their names, they fall into four sets.

1. Three names have no further noun: `devices_create`, `devices_get` and `devices_list`.
2. Four names contain `config`: `devices_get_config`, `devices_get_config_history`, `devices_get_default_config` and `devices_update_config`. Three of these use the verb `get`, and one uses `update`.
3. Three names refer to events, logs and telemetry: `devices_get_events`, `devices_get_logs` and `devices_get_telemetry`.
4. Two names refer to streams: `devices_streams_get` and `devices_streams_list`.

**Word order.** The position of the verb varies. The config, events, logs and telemetry tools put it directly after the prefix, as in `devices_get_logs`. The two stream tools put it last, as in `devices_streams_get`.

**Neighboring tools.** Device tools are one part of the Roboflow plugin's tool list, which also holds agent, annotation and auto-labeling tools. Two further entries stand apart from all four groups. One is `image_upload`, which comes immediately after the device tools on the listing. The other is `async_tasks_get`, which is listed between the annotation tools and the auto-labeling tools.